The end customer's Bedrock project plays the role on Amazon Bedrock that a workspace with Enterprise Frontier Safeguards (EFS) on plays on Claude Platform. It lives in the AWS account of the platform serving that customer and is linked to the customer's user profile. EFS is on for the project and off for the account. The platform enrolls the project with this command:

```bash
aws bedrock put-trusted-access-program-project-enrollment \
  --program-identifier anthropic-efs \
  --project-identifier "$PROJECT_ID" \
  --opt-in enabled \
  --region us-east-1
```